**Offering another plugin from a Claude Code marketplace**

To distribute a second plugin to the people who use your Claude Code plugin marketplace, add one more JSON object to the catalog file. A marketplace is a directory or repository that lists plugins and says where to fetch each one, and the rule is one object per plugin. Those objects belong in the `plugins` array of `.claude-plugin/marketplace.json`. A new one needs a `name` and a `source`:

```json
{
  "name": "my-second-plugin",
  "source": "./plugins/my-second-plugin"
}
```